An alert fires for a ferry-booking agent on Opus 5.5: hundreds of requests tripped the check on replayed reasoning overnight. The on-call engineer reads that as hundreds of separate bugs.

The figure is inflated. Opus 5.5 has preserved thinking, where the Claude API requires each replayed `thinking` block to match the conversation recorded in its `signature`. One edit to an earlier turn invalidates every thinking block after it. The agent resends its transcript on each turn, so the same stale block fails again on every later request that replays it. A single rewritten itinerary early in a long booking chat can show up on every request for the rest of that chat.

Counting failed requests therefore overstates the damage. Grouping them by conversation, and noting the turn where each first broke, shows how many breaks there really were.